**After a "Too Many Requests" response from the Compliance API, do I have to throw away my progress and page again from the start?**

No. A 429 Too Many Requests from the Compliance API costs you nothing that you had already fetched. Read the `retry-after` response header, wait that many seconds, and send the same request again with the same pagination cursor.

The refused call returned no data, so your position in the results has not moved, and the cursor from your last successful page is still the correct one. Suppose pages 1 through 40 succeeded and the call for page 41 got a 429 with `retry-after: 25`. You pause for 25 seconds and ask for page 41 again, using the cursor that page 40 gave you. Advance the cursor only after a request succeeds.